**AI Fluency Index: the six most common behaviors**

Anthropic's AI Fluency Index (February 2026) ranked 11 fluency behaviors by the share of 9,830 Claude.ai conversations that showed them. The top six were:

- Iterates and refines: 85.7%
- Clarifies goal before asking for help: 51.1%
- Provides examples of what good looks like: 41.1%
- Specifies format and structure needed: 30%
- Sets interaction mode: 30%
- Communicates tone and style preferences: 22.7%

A conversation could display more than one behavior, so the percentages overlap.